**Organization settings > Tunnels** in claude.ai, at https://claude.ai/admin-settings/tunnels, is where an Owner or Primary Owner of a Claude Enterprise organization opens the page for an MCP tunnel. On that page, every connect token and every certificate authority (CA) has a three-dot menu, and the **Revoke** action is found inside it.